The GitHub App that connects Claude Code to a self-hosted GitHub Enterprise Server (GHES) instance can be updated in place. If it lacks any required permission or webhook event, such as Checks (read and write) or the `pull_request_review_thread` event, add the missing items in the app's settings on the GHES instance. GitHub then asks an owner of each installation to approve the new permissions. An installation keeps running with its old permissions until that approval is given. GHES support in Claude Code is available for Team and Enterprise plans.